Hannah's script prints valid JSON and exits cleanly in her terminal, yet Claude Code treats it as broken. Its output includes a workspace token and, for good measure, an `Authorization` header she copied from another tool.

That extra header is the cause. Under `customHeadersHelper`, the Claude Code setting (v2.1.341 or later) that runs a command to generate HTTP headers, a command counts as failed when it sets an `Authorization`, `Host`, `x-api-key`, `If-*` or `anthropic-*` header. It also fails when it exits with a nonzero code or takes longer than 30 seconds. These are examples of failure, not a complete list.

Hannah's fix is to print only the header her gateway needs, as a JSON object of string values:

```json
{"X-Workspace-Token": "abc123"}
```

She should also keep the script under 30 seconds and have it exit with code zero.